**Worked example: the ten most widely used connectors in Claude Code**

An administrator at an organization on a Claude Enterprise plan wants the ten connectors with the most distinct users in Claude Code since June 1, 2026. She calls the Claude API's Get Connector Usage endpoint with a key that has the `read:analytics` scope:

```
GET /v1/organizations/analytics/connectors?starting_date=2026-06-01&filter[]=product:claude_code&order_by=distinct_user_count&limit=10
```

**The range.** `starting_date` is an inclusive UTC date, no earlier than 2026-01-01. It switches the endpoint into rollup mode, so each connector is aggregated over the whole period rather than reported for one day. The single-day `date` parameter is absent because a request uses one or the other.

**The product.** The `product` filter takes `chat_cowork_unified`, `chat`, `claude_code`, `cowork` or `office_agent`. The first of these is accepted only where Chat and Cowork unified is available.

**The sort field.** `order_by` supports five values: `connector_name` (the default), `distinct_user_count`, `read_call_count`, `unclassified_call_count` and `write_call_count`. Any other value returns 400.

**The direction.** She sends no `order` parameter. When `order_by` names a metric, `order` defaults to `desc`, which produces a top-N ranking. The `asc` default belongs to the endpoint's own sort column. Adding `order=asc` here would put the smallest counts first.

Next she ranks by write calls, replacing the sort field with `order_by=write_call_count`. This works for her June range. Sorting by `read_call_count`, `write_call_count` or `unclassified_call_count` returns 400 whenever the requested dates include a day before 2026-05-29, so a range that began in April would be rejected.